**Validation of `package` in a Claude Code `npm` plugin source**

The `package` field of an `npm` plugin source in `marketplace.json` is checked by Claude Code before anything is fetched. Refused values include a git address, a folder or `file:` path, and an `npm:` alias. A refused value fails the install with a message that names the value and the reason. For a git repository, use a `github`, `url`, or `git-subdir` plugin source. A folder in the marketplace takes a relative path, and an alias should be replaced with the package's own name.